**Finance wants our Claude output spend split into reasoning versus everything else. Does the response give me that number?**

It has since May 27, 2026. On that date the Messages API response gained `usage.output_tokens_details.thinking_tokens`, which reported how many of the billed output tokens were extended thinking. No beta header was required. The field sits at this path, shown here with an illustrative value:

```json
{
  "usage": {
    "output_tokens_details": {
      "thinking_tokens": 420
    }
  }
}
```

The count is a portion of the billed output tokens, so it gives the thinking side of your split directly. Streaming had one catch: the breakdown appeared only on the final `message_delta` event, so a streaming client had to read it there and not from earlier events.